**Design note: four Java conventions the Anthropic Java SDK declines**

Developers who open the Anthropic Java SDK, the Java client library for the Claude API, often notice that it skips several familiar idioms. Each omission has a specific reason.

*Plain enums.* Types such as `Model` look like enumerations but are open classes. Forward compatibility is the problem with a Java `enum`: an API update that introduces a new value in responses could trigger exceptions at runtime in code built on a closed set.

*Plain field types.* A field is held as `JsonField<T>`, a wrapper around the value type `T`, and not as bare `T`. The wrapper buys three things. It lets callers use undocumented API functionality. It lets the SDK check a response against its expected shape lazily. And it keeps a field that was absent distinct from one that was explicitly null.

*Data classes.* Adding a new field to a data class breaks backwards compatibility. Building on data classes would make every added field a breaking change, which the SDK sets out to avoid.

*Checked exceptions.* The SDK does not use them, for four reasons. Handling them is verbose. They push developers to handle errors at the wrong level of abstraction, where nothing useful can be done. They are tedious to propagate, and they combine badly with lambdas. Those last two drawbacks both stem from the function coloring problem. Checked exceptions are widely regarded as a mistake in Java, and Kotlin left them out on those grounds.

The enum and data class decisions share a concern with change over time: one guards against new values arriving from the API, and the other against new fields being added to SDK classes.